**Q: Archive or delete: is there any practical difference if I'm finished with a session in self-hosted Claude Managed Agents?**

There is when the agent writes to memory stores. The session's sandbox may hold changes to memory stores that it hasn't saved yet, and deleting the session loses those changes. Archiving the session first gives the sandbox time to save them, so the safer order is to archive and delete later.

On Docker Compose the two actions also differ in when the session's `/workspace` volume is removed: within about 1 hour for an archived session and within about 2 hours for a deleted one. A session that ended by a failure keeps its volume for 7 days after its last turn even when archived.